The WACC sheet template in the `dcf-model` skill (model-builder plugin, Anthropic's financial-services repository) lays out the weighted average cost of capital in four blocks. The first, cost of equity, takes three inputs: the risk-free rate from the 10-year Treasury, the 5-year monthly beta and the equity risk premium. The second, cost of debt, lists the credit rating, pre-tax cost of debt, tax rate and after-tax cost of debt. Capital structure comes third. The last block is the WACC calculation itself, which shows a weight, a cost and a contribution for equity and for debt.